A developer writing her first Claude Code plugin wants a working example that reacts to commands, edits and pane input. The diff mod, which provides the `/diff` pane in the anthropics/claude-code repository, is a mod: a plugin whose behaviour lives in a hooks module. Its module is `hooks/register.ts`, and everything under `hooks/` is its parts.

It hooks these events:

- `session.start`
- `ui.render` of `PromptHint` and of `Pane`
- `command.run` of `diff`, `clear` and `resume`
- the pane's `ui.close`, `ui.scroll`, `ui.focus` and `ui.key` (left and right arrows)
- `tool.call` of `Edit`, `Write`, `NotebookEdit`, `Bash` and `PowerShell`
- `turn.complete`
- `prompt.submit`

She can try it with this command, then run `/diff` inside a git repository with a modified file:

```sh
claude --plugin-dir /path/to/diff
```